Getting claims matched to exact document passages from Claude on AWS takes the Messages API and the feature named citations, which all models support. The choice among AWS access routes does not narrow that availability, because each of the three offers it. They are Amazon Bedrock, the separately listed Amazon Bedrock (bedrock-runtime), and Claude Platform on AWS. Managed Agents, by contrast, is marked Not available for citations.